**Q: Renewal Watcher's report came back with nothing flagged and an all-clear footer. So we're fine this week?**

Not necessarily. The README for Renewal Watcher, the Managed Agent template in anthropics/claude-for-legal that scans a contract repository for renewal and cancel-by deadlines, warns: "Quiet weeks are not clean weeks." A contract can fail to appear in the alert report for reasons unrelated to its real status. It may be missing from the CLM (the contract lifecycle management system that the agent reads), it may be mis-tagged, or it may be past its notice window without the metadata reflecting that. According to the README, the all-clear footer means that the agent ran. It does not mean that nothing needs doing.